**Q: My manager wants to know under what condition Claude's advisor tool pays for itself on agent work. What's the mechanism?**

On coding and agent tasks, the advisor tool (in beta) delivers higher intelligence at similar cost when it brings down two things: the total number of tool calls and the length of the conversation. The tool lets a lower-cost executor model get a plan from a higher-intelligence advisor model, whose tokens are billed at the advisor model's rates, so those reductions are what keep the cost similar. The first timing that drives the improvement is an early first call, placed once a few exploratory reads are in the transcript the advisor sees. An agent fixing a bug would open the relevant files, then consult. Difficult tasks also benefit from a final call after file writes and test outputs.